**Q: Our team wants to find out whether Claude is any good for what we're building before we commit. We're looking at Amazon Bedrock anyway. Can we try Claude out there?**

Yes. Anthropic's Claude models are available in Amazon Bedrock, the fully managed service that offers foundation models from leading AI companies through a single API. Bedrock makes it easy to experiment with the Claude models and to evaluate them against your own use case, which is the kind of trial you're describing. The service is also serverless, so your team has no infrastructure to manage while it runs those experiments.